**We're iterating on our agent daily, but production has to stay on the build we tested. How do I hold it there in Claude Managed Agents?**

Pin the version when production creates its sessions. After an update that changes the agent, new sessions get the latest version by default, which is what happens when you pass just the ID string, such as `"agent_abc123"`. Left that way, production picks up each day's edit with its next session.

Use the object form of the `agent` field in `POST /v1/sessions`, shown here in TypeScript:

```typescript
agent: { type: "agent", id: agentId, version: testedVersion }
```

`testedVersion` is the `agent.version` value you stored for the configuration you tested. Sessions that are already running need no action, as they keep the version pinned at creation. Managed Agents is in beta.